**Q: Our Claude Enterprise org now has HIPAA enabled. I told the team that anything they can still click on is safe for PHI. That's right, isn't it?**

No, and you should correct that message. Turning on HIPAA for a Claude Enterprise plan doesn't place every feature under your Business Associate Agreement (BAA). Each feature lands in one of three categories: covered by your BAA, available but not covered, or disabled.

The middle category is the catch, because those features still work even though the BAA doesn't cover them. Protected health information (PHI) should be processed only through covered features. As an administrator, find out which category each feature belongs to and configure the workspace to match. The Implementation Guide for HIPAA Entities on the Anthropic Trust Center gives each feature's status.